**A red-yellow-green price grid with a fixed color range**

Whole-number share prices printed in each cell, white lines of width 0.5 between cells, and a color bar labeled "Price per Share ($)" describe the DCF (discounted cash flow) sensitivity chart of Anthropic's initiating-coverage skill (equity-research plugin, `anthropics/financial-services` repository). Its red-yellow-green scale is pinned between 35 and 95, values that belong to the sample data. The y-axis labels stay level through `plt.yticks(rotation=0)`. The grid itself comes from one call to seaborn's `sns.heatmap` on the DataFrame `df`:

```python
sns.heatmap(df, annot=True, fmt='d', cmap='RdYlGn',
            cbar_kws={'label': 'Price per Share ($)'},
            linewidths=0.5, linecolor='white',
            ax=ax, vmin=35, vmax=95)
```